**My `CLAUDE.md` is full of IMPORTANT and NEVER EVER in capitals, because that's what used to get Claude Code to listen. Should I add more?**

No. Older Claude models sometimes needed the emphasis, but current ones follow a plainly worded line. Stacking on IMPORTANT and ALL CAPS now mostly makes Claude over-apply the rule.

If an instruction keeps getting missed, pick the fix that matches the cause:

* For a rule that can't bend, turn it into a hook or a deny rule. Claude Code itself applies those, instead of leaving the decision to the model.
* For a line that is getting lost in a long file, make the file shorter.